Priya builds a question-answering tool over a manufacturer's maintenance reports. She has two search prototypes: one looks for passages by meaning, the other by the words typed. Each finds passages that the other ranks poorly, and she is tired of choosing between them.

The multi-index RAG (retrieval-augmented generation) pipeline in Claude Academy's course Building with the Claude API shows how to keep both. Semantic search, which uses vector embeddings, lives in a Python class named `VectorIndex`. Lexical search, which uses BM25, lives in a class named `BM25Index`. The lesson joins them into one hybrid search pipeline so that the strengths of both approaches count. Priya would wrap her two indexes in a `Retriever` class, which sends each technician's question to both and merges the two ranked lists with reciprocal rank fusion, a method that scores each chunk by its rank in every list.